**Q: Which Python class talks to Claude in Microsoft Foundry? I went looking for a Foundry-specific package on pip.**

The class is `AnthropicFoundry`, and it ships in the `anthropic` package (`pip install -U "anthropic"`). For API key authentication, construct it with your key and your Foundry resource name, then call `client.messages.create(...)` with `model`, `max_tokens` and `messages`:

```python
import os
from anthropic import AnthropicFoundry

client = AnthropicFoundry(
    api_key=os.environ.get("ANTHROPIC_FOUNDRY_API_KEY"),
    resource="example-resource",
)

message = client.messages.create(
    model="claude-opus-5-6",
    max_tokens=1024,
    messages=[{"role": "user", "content": "Name three sorting algorithms."}],
)
print(message.content)
```

Swap `example-resource` for your own resource name. The `model` value is the deployment name, which defaults to the model ID, so use your custom name if you chose one. Never commit the key to version control. For Claude Mythos models, authenticate with Microsoft Entra ID tokens.